`mcp`, `Anthropic.Mcp` and `anthropic-java-mcp` name the places where four Anthropic SDKs keep their client-side MCP helpers, the functions that convert between Model Context Protocol (MCP) types and Claude API types. In Python, `mcp` is an extra, and it requires Python 3.10 or later. In Go, `mcp` is a subpackage of the SDK. C# uses `Anthropic.Mcp`, a separate package. Java uses `anthropic-java-mcp`, a separate artifact that requires Java 17 or later.